Long dependency upgrades kept pulling Rafael back to his keyboard to approve new package servers, so he moved Claude Code to the `auto` permission mode with Bash sandboxing still on. One download went through, while a second server that the installer contacted midway was blocked.

In `auto` mode, Claude can name a host that isn't yet allowed in the command's `allowed_domains` parameter, and auto mode's classifier reviews that host together with the command. Hosts Claude didn't name can be blocked, which accounts for the second server. A denied domain, `strictAllowlist`, or the managed `allowManagedDomainsOnly` setting can also refuse a host before the permission mode sees it.

When Claude asks to run a command unsandboxed, such as after a failure, and it needs approval, the classifier decides that too, apart from actions no mode auto-approves.